**The setup_fhir_project.py quick start script**

`scripts/setup_fhir_project.py` is the quick start script of the fhir-developer skill in Anthropic's Claude for Healthcare plugin. It scaffolds a new FHIR API project that follows correct Pydantic v2 patterns:

```bash
python scripts/setup_fhir_project.py my_fhir_api
```

The result is a FastAPI project containing models, helpers for OperationOutcome (the FHIR resource used for error responses), and Patient CRUD endpoints for create, read, update and delete.